**We have negotiated pricing with Anthropic. So a Managed Agents budget gets measured against our discounted rates, right?**

It doesn't. A session budget in Claude Managed Agents (beta) is enforced on list cost, which is the session's consumption priced at public list rates. Your contracted price plays no part in the check. The session hits its cap when the list-price total gets there, whatever discount your organization has.

In practice, a session with a cap of `"500"` ($5, since amounts are in cents) pauses once list cost reaches $5, and the amount you are billed for that work might be lower than the cap.